Working from a train with patchy Wi-Fi, a mobile developer can't continue a saved conversation on the office Mac that builds his app. His administrator finds a log line ending in `lost` and is ready to rework the machine's settings.

The step for that ending is a retry. In Claude Desktop's `main.log`, in the device's logs directory, the newest line containing `[SSH] Whether conversations on <host> may be resumed here:` gives the result for a Linux or macOS SSH host as its last word. Before 18.19841.0, the line contains `[SSH] Whether Claude Code on <host> goes to Amazon Bedrock and is held to it:`.

`lost`, `no_claude_code` and `launcher_file_not_told` mean that the connection dropped, or that the host didn't yet say which Claude Code or launcher it has. The user should try again.